Legacy ZDR is the single exception to the zero data retention (ZDR) status of Claude Managed Agents (beta). Self-hosted Managed Agents under Legacy ZDR are excepted; otherwise Managed Agents, including custom tools (tools your own code runs) in self-hosted sandboxes, is not eligible for ZDR. Sessions are stateful resources, and their transcripts persist until you delete them.